The Asana plugin can be added to Claude Tag in one of two ways during Asana connector setup. If the connect form offers to include the plugin, leave that box selected. If the form makes no such offer, add the plugin on the **Skills and plugins** tab of the Claude Tag settings. The plugin matters because it is how Claude knows how to call Asana's API.